Meeting ID and Meeting UUID are two different Zoom identifiers, and the Zoom plugin's REST API runbook (Anthropic's knowledge-work-plugins repository) tells developers to keep them apart. The numeric Meeting ID is used for many standard meeting operations. The Meeting UUID is used for some past-instance, recording and report operations. When the endpoint documentation mentions a UUID and the value contains `/` or `+`, the runbook says to encode it carefully, applying the required URL encoding, including double-encoding for the UUID where needed.